Kofi wants to give his retiring mentor something printed with the logo of the lab they built together. He assumes custom merch services are only for big companies with designers and a regular printer, and he has neither.

The Merch Maker plugin's listing on the Claude marketplace names a broader audience. It is for people and teams who want branded merch without a design tool or a print vendor. The listing gives three examples: a company ordering for staff, a club or event organiser, and someone making a gift. Kofi fits the third example. The same description covers an HR lead outfitting new hires or a chess club secretary planning tournament shirts, since the common thread is wanting branded items without design software or a printing supplier.